**Handoff memo: certificate duties for the new on-call engineer**

You now own our MCP tunnel, which runs under Docker Compose with programmatic access. MCP tunnels for Claude Platform are in research preview. This memo covers the server certificate that the tunnel's proxy uses.

Monitoring is on us. Whoever operates the deployment has to track when the certificate expires and renew it before that date.

Renewal is one command, using the `setup` service defined in `docker-compose.yaml`:

```bash
docker compose run --rm setup renew-cert --output=dir:/data
```

You may notice that the service's `command` contains `init` arguments and wonder whether this repeats the install. It doesn't pass them. The arguments you type take the place of `command`, the `entrypoint` stays, and the process that actually runs is `/setup renew-cert --output=dir:/data`.

For recurring runs, add one flag:

```bash
docker compose run --rm setup renew-cert --output=dir:/data --renew-before=720h
```

With `--renew-before=720h`, the command is a no-op whenever more than 30 days of validity are left. A certificate with 60 days remaining is left alone, for example. This is what makes the command safe to put on a fixed schedule.

Skip the restart afterward. The proxy keeps polling the file named by `tls.cert_file` in its configuration (`/data/tls.crt` in ours) and picks up the replacement automatically. That reload behavior is the same in a manually provisioned deployment, should you ever look after one.